A warehouse inventory bot on AKS reached the Claude API without trouble until the company's identity team changed a token policy. Now authentication fails with a `401` `authentication_error` whose message is only `Authentication failed`. The bot uses Entra Workload Identity and exchanges an Entra token for an Anthropic access token.

Token lifetime is a cause to check. Entra `client_credentials` tokens default to 60 to 90 minutes, but a tenant token-lifetime policy or Continuous Access Evaluation (CAE) can lengthen them. The federation issuer that the Claude Console's **Connect workload** wizard creates accepts up to 7,500 seconds.

The developer decodes the Entra token and subtracts `iat` from `exp`. If the result is above 7,500, she opens the Workload identity page in the Claude Console, goes to the **Issuers** tab, edits the issuer, and raises `max_jwt_lifetime_seconds` to match. Exchanges keep returning the opaque error until that edit is made.